**I've been reading `capabilities.code_execution` to see whether a model has the code execution tool. Is that the right field?**

No, that one answers a different question. In the Claude Models API, support for the code execution tool itself lives at `capabilities.server_tools.code_execution`. The top-level `capabilities.code_execution` entry tells you whether code that the model runs inside the code execution tool can call the other tools in the request. That ability is what programmatic tool calling uses, and so does dynamic filtering for web search and web fetch. Check the nested field for "can this model use the tool", and the top-level field for "can its code call my other tools".